`/bin/rm` and `find -delete` can still run in Claude Code when `Bash(rm *)` is configured as a deny rule. The gap exists because a Bash rule is compared with the command's literal text and doesn't consider the underlying executable, and neither of those commands matches the pattern. When a deny rule misses commands this way, the mechanism to use is a `PreToolUse` hook.